**Tuning two cost levers at once without testing every combination**

A developer with an eval who wants a cheaper Claude setup has two large levers: which model tier to call and how much effort to request. These belong together as the two axes of a single surface. Exhaustive testing is wasteful, because the bulk of the combinations sit where cost is highest and each one must be paid for. Stepping through a chosen path of combinations avoids that spend, and the technique is called a staircase walk.